**The `thinking` field comes back empty on Claude Opus 5.6. Safe to drop those blocks when I send my tool result?**

No, keep them. With thinking on, the Claude API requires the `thinking` blocks of the last assistant message to go back in the request that carries the tool result. An empty field just reflects `display: "omitted"`, the default on Claude 4.7 and later models, and the block must still be returned. The simplest way is to resend the entire `content` array untouched. In the Python SDK, where `response` is the reply containing the tool call and `tool_results` is your list of `tool_result` blocks:

```python
messages = [
    {"role": "user", "content": "What's the weather in Paris?"},
    {"role": "assistant", "content": response.content},
    {"role": "user", "content": tool_results},
]
```